**My Go middleware receives a Claude Messages request as raw JSON. I'd like to read fields like the model, then forward it with nothing lost. How?**

The Anthropic Go SDK handles this with two calls, and they work equally for JSON from a database or an earlier request. First, `UnmarshalJSON` populates the struct so that your code can read its fields. Second, `param.SetJSON` (SDK v1.20.0 or later) attaches the raw bytes, which avoids the silent loss that a plain unmarshal and re-marshal can cause.

```go
import "github.com/anthropics/anthropic-sdk-go/v2/packages/param"

// b holds the raw request JSON
var params anthropic.MessageNewParams
if err := params.UnmarshalJSON(b); err != nil {
	panic(err)
}
param.SetJSON(b, &params)
```

Marshaling `params` now produces the stored JSON instead of output built from its fields.